When your sign-in has changed since a Claude Code conversation began, continuing under the current sign-in hands that account the conversation's history, and the history includes files Claude read. The dialog you meet in this situation reads "This session belongs to another account", or ends in "another organization" or "another workspace" instead, and it lets you choose which sign-in to use.